# Recipe: a subshell that makes an Anthropic Admin API script use its OAuth token

**When to use it.** Your shell normally exports `ANTHROPIC_API_KEY`, which the default Anthropic SDK client and the `ant` CLI read automatically. That suits most of the Admin API (the organization management endpoints under `/v1/organizations/*`). The API takes the key in `x-api-key` or as `authorization: Bearer`, and releases that send API version `2026-10-21` choose the second form. Some operations, however, require an `org:admin` OAuth token:

- requests to the service account, federation issuer and federation rule endpoints, which reject API keys, `sk-ant-admin...` keys included
- requests that create, change or delete a telemetry destination

**Why exporting the token isn't enough.** With both `ANTHROPIC_API_KEY` and `ANTHROPIC_AUTH_TOKEN` set, the SDKs and the CLI pick the API key. The token goes unused and the OAuth-only call is refused.

**The recipe.** It assumes an `ant` profile named `admin` that has already logged in with `--scope "org:admin"`. The file `update_service_accounts.py` stands for your own Python script built on the default SDK client.

```bash
(
  unset ANTHROPIC_API_KEY
  unset ANTHROPIC_BASE_URL
  export ANTHROPIC_AUTH_TOKEN=$(ant auth print-credentials --profile admin --access-token)
  python update_service_accounts.py
)
```

The parentheses start a subshell, so the variables in your outer shell keep their values. The first `unset` removes the key that would otherwise win. The second keeps a proxy or gateway named in `ANTHROPIC_BASE_URL` from receiving the admin token. The SDK reads `ANTHROPIC_AUTH_TOKEN` and sends it in the `authorization: Bearer` header.

These tokens are short-lived. A 401 response calls for exporting the token again, which running the block a second time does.